Staff at a small land trust copy text out of shared documents and into their personal AI accounts, unaware that the organization's Claude account can already reach those files. The "which tools" section of an AI use policy, as Claude Academy's nonprofit tutorial lays it out, fixes this. It sends staff to the organization's account instead of personal ones, names the connectors (links to other systems) and skills that are on, and states whether memory is on. The tutorial says to tell staff to use the connectors and skills, because most of the time savings come from them.

In the example policy, Google Drive and Gmail are connected and encouraged, Salesforce is marked "not yet," and staff must ask the policy owner before connecting anything else. It also lists the enabled skills and suggests starting with the one staff requested most.